Extracted-text attachments are chat uploads that claude.ai stored as text pulled from the file, which happens with some Word, PowerPoint, and PDF uploads. For these attachments, Anthropic's Compliance API does not include the original file. A request to the file content endpoint returns the extracted text. The condition is how claude.ai stored the particular upload, so it applies to some files of those formats, not necessarily all.